Harvest season is approaching, and the maker of a tractor-maintenance assistant lets each dealership pick its Claude model from a dropdown. Cheaper resends after a refusal should switch on only for models that offer them, so the developer needs an allowlist.

The feature is fallback credit: a retry on another model is billed at cache read prices, which differ by model, when it sends the refusal's token. It is in beta, and requests carry the header `fallback-credit-2026-07-01`. Ten models are supported:

- Opus: `claude-opus-5-6`, `claude-opus-5-5`, `claude-opus-5`
- Sonnet: `claude-sonnet-5-6`, `claude-sonnet-5-5`
- Fable: `claude-fable-5-2`, `claude-fable-5-1`, `claude-fable-5`
- Mythos: `claude-mythos-5-2`, `claude-mythos-5-1`

In the Python SDK, the header is set with `betas=["fallback-credit-2026-07-01"]` on `client.beta.messages.create`. After a refusal, the token is read from `response.stop_details.fallback_credit_token` and passed as `fallback_credit_token` on the retry. A retry without it costs the normal price.